**`BetaModelListParams` (Go) versus `ModelListParams` (C#, Java)**

`anthropic.BetaModelListParams` is the Go SDK type passed to `client.Beta.Models.List` for a beta model listing on Claude API version `2026-10-21`. Go's `ModelGetParams` and `ModelListParams` have no `Betas` field. C# and Java use no new class name: their beta methods take `ModelListParams` and `ModelRetrieveParams` from `Anthropic.Models.Beta.Models` (C#) and `com.anthropic.models.beta.models` (Java).

```go
page, err := client.Beta.Models.List(ctx, anthropic.BetaModelListParams{
	Betas: []anthropic.AnthropicBeta{beta},
})
```